**Can I bookmark the session viewer URL?**

*I'd like to save the link that `--web` prints and reuse it all week.*

That link isn't reusable. The URL from `ant beta:sessions connect --web` (`ant` CLI 1.32.0 or later) can be opened once, within 2 minutes of being printed. Reloading the tab that opened it works, but viewing the Claude Managed Agents session anywhere else means running the command again.

One failure doesn't use up the single opening. The latest `ant` version launches the viewer through a redirect file in your system's temporary directory, and a browser that can't access that directory shows an error such as "File not found" or `ERR_FILE_NOT_FOUND`. In that case, paste the printed URL into the address bar before the 2 minutes pass.